Option C, the settlement response, is one of four reactions to an inbound demand letter in the `/demand-received` skill of the litigation-legal plugin in Anthropic's claude-for-legal repository. It fits when early resolution is cheaper than litigation and the company is willing to discuss without admitting. The skill requires researching the applicable settlement-communication rule (FRE 408 or the state equivalent), structuring the response so that its substance, not just its label, qualifies as a compromise discussion, and being careful not to waive claims. The next step is `/demand-intake` with this setting:

```
type: settlement-response
```